**Code review: a key policy statement and CLI command for Claude CMEK**

A teammate submitted this statement from `key-policy.json` for an AWS KMS customer-managed encryption key (CMEK) that Claude Platform will use:

```json
{
  "Sid": "AllowAnthropicCMEKCrypto",
  "Effect": "Allow",
  "Principal": {
    "AWS": "arn:aws:iam::915198916910:role/anthropic-cmek-client-us"
  },
  "Action": ["kms:Encrypt", "kms:Decrypt"],
  "Resource": "*"
}
```

**Principal: correct.** It is Anthropic's published role. The pull request notes say it was pasted from a chat message, though. Take the ARN only from Anthropic's documentation, never from chat or email.

**Condition: missing, and blocking.** Verification fails without it. Add this to the statement, with the Anthropic organization ID in place of the placeholder:

```json
"Condition": {
  "StringEquals": {
    "kms:EncryptionContext:anthropic:org_uuid": ["<ORGANIZATION_UUID>"]
  }
}
```

**Rest of the file: check it.** The complete policy uses Version `2012-10-17` and holds two more Allow statements on `"Resource": "*"`. `AccountRootAdmin` grants `kms:*` to `arn:aws:iam::<AWS_ACCOUNT_ID>:root`. `AllowAnthropicCMEKDescribe` grants `kms:DescribeKey` to Anthropic's role, and that one carries no condition.

The accompanying AWS CLI command is right:

```bash
aws kms create-key \
  --region us-east-2 \
  --description "Anthropic CMEK" \
  --key-usage ENCRYPT_DECRYPT \
  --policy file://key-policy.json
```

Choosing `us-east-2` gets the lowest latency, although any AWS commercial region is allowed. One follow-up remains: record `KeyMetadata.Arn` from the command's output, because the admin who adds the key in Claude needs that ARN.